**Q: I tried `"country": "usa"` and `"timezone": "PST"` as a search location for my Claude Managed Agents agent. What formats am I supposed to use?**

The `user_location` setting on the `web_search` tool expects standard codes. `country` is a 2-letter uppercase ISO 3166-1 code, so write `US`. `timezone` is an IANA name such as `America/Los_Angeles`. The object always has `"type": "approximate"`, along with at least one of four optional fields: `city`, `region`, `country` and `timezone`.

```json
{
  "type": "web_search",
  "name": "web_search",
  "enabled": true,
  "user_location": { "type": "approximate", "country": "US", "timezone": "America/Los_Angeles" }
}
```

That entry goes in the `configs` array of `agent_toolset_20260401`. An invalid IANA `timezone` is rejected, and so is a country the search provider does not support. The setting does not apply to `web_fetch`.